**Q: Experienced with other LLM stacks, where I condense turns 1 through 20 into a paragraph once the conversation grows. What's the Claude equivalent?**

On Claude models with preserved thinking, avoid that pattern. Summarizing earlier turns in place is a rewrite of the history, and it invalidates all the thinking blocks that follow the summarized part. The request you send next can fail with a 400 error.

The Claude API's recommended alternatives leave your history intact. Use server-side context management in place of client-side rewriting, and use mid-conversation system messages when you need to tell Claude something new along the way. Your own code should only append, adding each assistant turn exactly as returned, with its thinking blocks included.